**"Environments are managed by your organization" in Claude Code**

"Environments are managed by your organization" and "Your organization doesn't allow sessions in this environment" are messages that can appear with Claude Code cloud sessions. Either one may mean that an Owner of the Team or Enterprise organization turned off personal environments, the Anthropic-hosted environments that belong to one person. To resolve it, select a shared or self-hosted environment for new sessions, scheduled tasks, and projects. From the Claude Code CLI, choose one with this command:

```
/remote-env
```